An engineering lead, Aiko, wants a daily job that reads production errors and proposes fixes. Before assigning the work, she needs to sketch its stages on a whiteboard for her team.

The automated debugging GitHub Action with Claude, as taught in the Claude with Amazon Bedrock course, runs in five steps:

1. **Setup:** the action checks out the repository, installs dependencies and sets up Claude.
2. **Log analysis:** the AWS CLI fetches CloudWatch logs from the last 24 hours.
3. **Error processing:** Claude analyzes the logs, removes duplicates and identifies unique errors.
4. **Fix implementation:** Claude attempts to fix each error by modifying the appropriate code.
5. **Pull request creation:** the fixes are committed and a pull request is opened automatically for review.

The action runs automatically every day, and Aiko's team steps in at the end to verify the fixes before merging.